# Refining a generated agent

The AI-Assisted Agent Generation Template in the plugin-dev plugin's agent-development skill (anthropics/claude-plugins-official) treats an agent generated by Claude as a starting point. Its recommendation is to generate first and refine manually afterward. Hand editing is called for when the agent needs very specific project patterns, custom tool combinations, a unique persona or style, integration with existing agents, or precise triggering conditions.

Improvement follows a fixed sequence. The developer identifies what is missing or wrong, edits the agent file manually, re-validates it and tests it again. Edits concentrate on four targets: better-named trigger scenarios in the `description:` field and the "When to invoke" body section, a more specific system prompt, clearer process steps, and a better output format definition.

The template's sample `test-generator` agent shows what an explicit process looks like. Its system prompt has the agent first read the target code and then identify testable units, meaning functions, classes and methods. Next the agent designs test cases, with inputs, expected outputs and edge cases. It then generates tests that follow project patterns, and finally adds assertions and error cases.

Project details and output requirements can also be stated earlier, in the request itself, and the template advises doing so. One of its examples asks for a code review agent and notes that the project uses React and TypeScript, so the agent should check React best practices and TypeScript type safety. Another asks for a performance analysis agent and specifies the output in advance: specific recommendations with file names and line numbers, plus estimated performance impact.